**`session.error` after a model update: check data retention**

`session.error` is the event that Claude Managed Agents (beta) sessions report when they call a model whose data retention requirement the workspace doesn't meet. The agent update itself can succeed in that situation, so a successful update doesn't prove the model is usable. Before changing the agent's model, confirm three things about the workspace: it can use the new model, its rate limits for that model are high enough, and it satisfies any data retention requirement.